**Manifests filled in by hand**

A person can fill in the list of design variants for a trade study by hand when no CAD backend is available at all. The claude-for-manufacturing plugin accepts that as valid input, and its `trade-study-report` skill proceeds without remarking on the missing CAD details. Under the plugin's variant manifest contract, the case arises when two header fields are null together: `base_model` and `cad_backend`.